When will the results of delegated work reach the coordinator? Not in the moment of handing it off: the report written by the subagent turns up in a subsequent coordinator turn. So a coordinator agent that sends a code change to three reviewers has no findings to merge at the point of sending it. This timing applies to Claude Managed Agents multiagent sessions (beta), where spawning a subagent returns immediately.